**Q: Any measured data on scheduling cache-breaking changes in an agent session, say an effort switch plus a new tool?**

Anthropic tested this on August 24, 2026, with an issue-triage agent on Claude Sonnet 5, the 5-minute prompt cache, and five sessions per arm at list prices. Two arms started at low effort, then switched to the default effort and added one tool. Doing both on the first request after the first compaction (the step that summarizes the context) cost $0.75 per session, the cheapest result. Making them mid-session, at requests 12 and 17, cost $0.95. Staying at default effort with no changes cost $0.81. The $0.75 arm beat the no-change arm because of its early low-effort requests and second compactions in two no-change sessions, not caching.